The Claude Code setting `terminalProgressBarEnabled` controls a progress indicator on the terminal tab or taskbar, and that indicator does not always clear when a turn finishes. It remains visible for as long as background subagents or dynamic workflows are still running, and it clears once the session is idle. The setting defaults to `true`, and Claude Code reports the state only in ConEmu, Ghostty 1.2.0 or later, and iTerm2 3.6.6 or later.